**If I sign the CLA for Anthropic's claude-code-playground repo, am I stuck answering bug reports on my code afterward? I only have a few spare hours a month.**

No. Section 6, "Support and Warranties," of the Individual Contributor License Agreement (CLA) v2.2 for the claude-code-playground GitHub repository says contributors are not expected to support their Contributions, except to the extent they want to. A Contribution here means original work of authorship intentionally submitted to Anthropic, PBC for inclusion in, or documentation of, products it owns or manages. The agreement gives three options in one sentence: "You may provide support for free, for a fee, or not at all." You could help at no charge, charge for your help, or offer none.